A freelance developer has agreed to finish a small company's Zoom chat integration, and something in it is broken. She wants a short list of places to look before reading through long documentation. The Zoom plugin, a partner-built Claude plugin in the anthropics/knowledge-work-plugins GitHub repository, is made for planning, building and debugging Zoom integrations. Its team-chat skill includes a reference file titled "Error Codes (Common Patterns)", found at `partner-built/zoom-plugin/skills/team-chat/references/error-codes.md`.

That file sorts common failures into three groups: auth errors, webhook errors and message rendering issues. She can match her symptom to a group first. A rejected access token falls under auth errors, missing events fall under webhook errors, and a card that does not display falls under message rendering issues. Each group then lists the usual causes to check.